The owner of a wine-pairing app decided that its suggestions should be computed only in the US. The developer added the setting to the first call of each chat and assumed that later calls would inherit it.

On Claude Models on Google Cloud (Anthropic managed), the location of inference is controlled by `inference_geo` (data residency), and it is chosen on each request. A request that doesn't set it uses the default, `"global"`. Every call meant to be US-only therefore needs the field:

```json
"inference_geo": "us"
```

The developer can't move the choice up to the workspace either, because the workspace's geo settings are read-only on this platform. A shared function that builds all requests is a practical place to add the field. The budget should allow for the cost: US-only inference is billed at 1.1x the price.